**Zoom Web Campaign SDK: which methods can I call once it's ready?**

Five are listed in "Web Lifecycle and Event Model", the Contact Center web reference that ships with the partner-built Zoom plugin for Claude in the anthropics/knowledge-work-plugins repository:

- `open`
- `close`
- `show`
- `hide`
- `endChat`

The reference treats `close`, `hide` and `endChat` as three distinct methods. Calling methods is the third step of the Web Campaign SDK Runtime. It comes after loading the script with an API key and waiting for the `zoomCampaignSdk:ready` event, and the step listed after it is subscribing to or unsubscribing from SDK events.